Vasara's listing in the Claude marketplace includes six search tools for legislation and official sources: `search-laws`, `search-legal-acts`, `search-legal-sources`, `search-municipalities-documents`, `search-organization-documents` and `search-organization-websites`. The plugin, which covers case law and legislation across Lithuania and the EU, also has a tool called `get-legal-research-instructions`.